**`CLAUDE_CODE_MAX_SUBAGENT_SPAWN_DEPTH`**

`CLAUDE_CODE_MAX_SUBAGENT_SPAWN_DEPTH` is the setting that allows deeper subagent nesting in the Claude Agent SDK for TypeScript. It became necessary for nested designs in version 0.3.217, which lowered the depth cap from 5 to 1. After that change, subagents no longer spawned nested subagents by default, and an application that wants a subagent to start subagents of its own sets this variable.